A news-briefing app hands long threads to a different Claude model for follow-up questions, and its developer wrote a branch that strips one thinking option before each handoff. He wonders whether the branch can go.

The option is `thinking.block_binding`, which controls preserved thinking, the check binding each `thinking` block to its conversation. Under the beta header `thinking-binding-controls-2026-08-01`, the Claude API accepts the object wherever the request's `thinking` type allows it. It can therefore stay across a switch, provided every model in the route accepts it with the type sent. On a model that runs the check, such as Claude Fable 5.2, that type is `adaptive`; with `"disabled"` the object is a 400 on every model.

On a model without preserved thinking the object is a no-op, but it still reports model-check drops: blocks removed because the current model cannot read them, with reason `model_binding_mismatch`.